**I asked Claude to wrap its answer in `<summary>` tags and set a stop sequence, but my regex for the closing tag never matches. Is the response broken?**

No, the closing tag is supposed to be missing. In the Claude Cookbook guide "Summarization with Claude" (August 2024), the prompt tells `claude-sonnet-5-5` to put its entire summary inside `<summary></summary>` tags, and the Messages API call passes `stop_sequences=["</summary>"]`. That stop sequence ends generation and trims `</summary>` from the reply, so only the opening tag needs handling:

```python
return get_text(response).split("<summary>", 1)[-1].strip()
```

`get_text(response)` is the guide's helper for getting the reply text. Splitting once on `<summary>` and keeping the last piece throws away the opening tag along with anything Claude wrote before it, and `.strip()` removes surrounding whitespace.